Gardeners ask a seed catalog's assistant about soil type, frost dates and stock for the same order. The three lookups are independent, but they often come back across three turns, and the developer wonders what can be changed without touching the tools.

The wording can. On the Claude API, targeted prompting raises the likelihood of parallel tool calls (several tool calls in one response) for all Claude models. It can go in two places.

The system prompt is the first. For Claude 4 and later models, add:

```text
For maximum efficiency, whenever you need to perform multiple independent operations, invoke all relevant tools simultaneously rather than sequentially.
```

A specific user message is the second. A request phrased like "Check the weather in Paris and London simultaneously." encourages parallel calls for that message. Prompting improves the odds and is not a guarantee.